Adding `user_ids[]` or `project_ids[]` to a new-activity poll of remote (cloud-run) sessions makes the Claude Compliance API answer 400 `invalid_request_error`, because that poll permits no extra filter except `organization_ids[]`. The same error type results from leaving out the lower bound (`updated_at.gte` or `updated_at.gt`) or from a first-page bound older than 30 days. These restrictions come with `order_by=updated_at` on `GET /v1/compliance/apps/sessions/remote`.